A finance analyst at a company that already pays Anthropic directly is asked to keep all AI usage costs on one bill, and now the IT group wants to adopt Tessera AI, a Claude-powered enterprise transformation product. Tessera AI supports linked billing, which is in beta. The condition is that Anthropic must bill the company's Claude Platform organization directly. If it does, the company can link that organization in Tessera AI, and Anthropic then bills the company for the Claude usage that happens there. So the analyst's first check is who invoices the Claude Platform organization. If it is Anthropic, the Claude usage from Tessera AI lands with Anthropic's billing once the link is made.